**Site meeting summaries and a requested settings box**

Foremen on construction projects record their weekly site meetings in an app, and Claude produces a summary using directions that only the app's developer wrote. Several customers now want a settings box where they can type how the summary should be done.

As it stands, the app is a meeting recap that Claude Platform treats as non-promptable, for the reason of limited instructions: only the developer writes the instructions, and end customers can't add to or change them. Offerings are classified as promptable or non-promptable by what end customers can do, so the settings box matters. A meeting recap is promptable if end customers can get open-ended output by any of three routes: tailoring the instructions in their own words, prompting edits to the recap, or opening a chat. A box that yields open-ended output takes the first route and makes the app promptable.